Someone who works at the command line, someone who writes code in VS Code (Visual Studio Code), and someone who prefers a JetBrains IDE can all use the same agentic coding tool from Anthropic where they already work. That tool is Claude Code. Beyond the terminal and those editors, it can also be reached on the web and inside the Claude Desktop app.